**Q: I'm writing a skill so Claude Code checks its own changes. How should I define "done" in it? Is "reviewed the diff and it looks correct" good enough?**

It isn't. For a verification skill, a change counts as done when the gates were run and observed, and the results were stated explicitly. The gates are the checks the change must get through, such as running the test suite and confirming that no test was weakened to force a pass. Reading the diff is one of the skill's steps, but "the code looks right" from the diff alone doesn't meet the bar. Write the procedure so it ends with an explicit pass or fail and the evidence that supports it.